Royalty statements at an independent publisher draw on tens of thousands of sales rows. To keep token costs down, the developer truncates the sales tool's reply, and the totals come out wrong.

Programmatic tool calling on the Claude API removes the token reason for truncating. Claude writes code that calls the tool inside a code execution container, and the results of those calls go to the running code. They are not added to Claude's context and do not count toward input/output token usage. What enters the context is the final code execution result, such as:

```json
{
  "type": "code_execution_result",
  "stdout": "Royalties totalled for 12 authors.",
  "stderr": "",
  "return_code": 0,
  "content": []
}
```

Only that result and Claude's response are counted as tokens, while the feature itself is priced like code execution. It requires tool version `code_execution_20260120` or later and a supporting model, for instance `claude-opus-4-8`.